**Q: My understanding is that the Pega Blueprint connector lets Claude reach Blueprint over MCP, so I can describe an app idea in ordinary words and get the design back in the same chat. Have I got that right?**

Yes, that matches how the Pega Blueprint listing in the Claude marketplace describes it. The connector exposes Blueprint's generation engine, the part of Pega's AI-powered application design tool that produces designs, to Claude via MCP. You write your idea in plain language, and according to the listing it can be turned into a complete, build-ready application design without your leaving the conversation with Claude.